**A coworker says we lose cross-session memory once we move our Claude Managed Agents sandboxes onto our own servers. True?**

Your coworker is mistaken. Memory stores work in self-hosted sandboxes, which are sandboxes on your own infrastructure that run the agent's tool calls.

A memory store in Claude Managed Agents is a collection of text documents that an agent reads and writes, so that information persists across sessions. An agent might record a project's naming conventions in one session and read them in the next.

With a self-hosted sandbox, your worker handles the transfer. It downloads the memory store into the sandbox and syncs it back to the store.